Anthropic's article "Reducing cost and improving performance with Claude Platform", written by Lance Martin, published September 8, 2026 and later updated for Opus 5.5, described a model migration test on a customer support benchmark. Six legacy prompts, each carrying one planted anti-pattern (an instruction or setting that hobbles frontier models), were run on Opus 4.8 and then on Opus 5.5 with only the model ID changed. The article reported that the migration reduced cost by around 18%. It attributed the saving to pricing: input tokens and prompt cache reads are cheaper on Opus 5.5 than on Opus 4.8.